**Classic and Granular Zoom Scopes Compared**

An OAuth scope is a named permission that an app asks for when it is authorized. The zoom-oauth skill, part of the partner-built Zoom plugin in Anthropic's knowledge-work-plugins repository on GitHub, describes two scope types that Zoom supports.

| | Classic scopes | Granular scopes |
|---|---|---|
| Status | Legacy | New, fine-grained |
| Intended for | Previously created apps | New apps |
| Structure | Three levels | `<service>:<action>:<data_claim>:<access>` |

Classic scopes are sorted by level. A user-level scope reaches one individual user's data. An admin-level scope gives account-wide access and requires the admin role. A master-level scope serves master-sub account setups and requires the account owner.

Granular scopes spell out the permission in four colon-separated parts. The service names a product area such as `meeting`, `webinar`, `user` or `recording`. The action is one of `read`, `write`, `update` or `delete`. The data claim is a category of data, for instance `participants` or `settings`. The access part is left empty for user access, or set to `admin` or `master`. The skill's example is:

```
meeting:read:list_meetings:admin
```

Here the service is `meeting`, the action is `read`, the data claim is `list_meetings`, and access is `admin`.

Granular scopes can also be marked optional, which lets the user decide whether to grant them. A basic authorization request relies on the defaults from the app's build flow. An advanced request sets scopes for that request alone, with required ones in `scope` and optional ones in `optional_scope`:

```
https://zoom.us/oauth/authorize?client_id={CLIENT_ID}&response_type=code&redirect_uri={REDIRECT_URI}&scope={required_scopes}&optional_scope={optional_scopes}
```